One message from the Claude Code CLI that exceeds `max_buffer_size` makes the Python Agent SDK (`claude-agent-sdk`) raise the same exception as a JSON parsing failure. For diagnosis, read `line` to see the text that could not be parsed and `original_error` for the underlying JSON decode exception. The class is `CLIJSONDecodeError`, a subclass of `ClaudeSDKError`.

```python
async def main():
    try:
        async for message in query(prompt="Read the large log file"):
            print(message)
    except CLIJSONDecodeError as e:
        print(e.line)
        print(e.original_error)
```